After switching off a Claude API key, Samira, who leads operations at a furniture retailer, wants to notify whoever depends on it. She needs to know whose identity the key was using.

The `principal` field of the Claude API's `APIKey` object, which the Disable API Key endpoint returns, names the party that the key acts as. It has two shapes. For a User:

```json
{"type": "user_actor", "user_id": "user_01WxYzAbCdEfGhJkMnPqRsTu"}
```

For a Service Account, `type` is `"service_account_actor"` and the ID is in `service_account_id`. Samira's notification script should check `type` first, because the ID field has a different name in each shape. It also has to handle a third case: `principal` is `null` when the key is not bound to a principal, so there is no ID to read.